An engineering manager at a Zoom distributor is estimating how much work it would take to wrap all of Zoom's partner selling calls in an internal library. She needs to know how many there are and how they group. According to the Commerce reference in the partner-built Zoom plugin (GitHub repository anthropics/knowledge-work-plugins), the Zoom Commerce API has 33 endpoint operations across 31 path templates, organized under 8 tags:

- Account Management: 4
- Billing: 3
- Deal Registration: 5
- Order: 4
- Platform: 3
- Product Catalog: 3
- Quote: 6
- Subscription: 5

Operations outnumber path templates because some paths accept more than one method. Both `/commerce/deal_registrations/{dealRegKey}` and `/commerce/quotes/{quoteReferenceId}` take GET and PATCH. Quote, with six operations, is the largest tag.